**A WSL connection that can change Windows files**

Shell commands that run without a sandbox and can modify files on the Windows side as well as in Ubuntu are the trade-off of linking Claude Science to Ubuntu in WSL 2 (Windows Subsystem for Linux) by SSH. To set it up, prepare Ubuntu first:

```bash
sudo apt install openssh-server bubblewrap
sudo service ssh start
```

Next, `hostname -I` in the same terminal prints the address. The Claude desktop app takes the SSH host in the form `username@address`, using your Ubuntu username. Finish by selecting **Trust and connect** and typing the Ubuntu password.